A load-testing service returns one line per request that it fired, 5,000 lines in a typical run. Its developer now delivers that output after the test ends and wants to estimate the extra tokens.

This is a late result in async tools on the Claude Messages API: the call first gets a `tool_result` with `status: "running"`, and another `tool_result` for the same call carries the output later. In a late result, the API adds one or two tokens for each line of the application's output, and those count toward input tokens.

For 5,000 lines, that is 5,000 to 10,000 tokens on top of the output itself. A 25-line summary of latency percentiles and errors would add 25 to 50. Because the overhead follows the line count, sending a summary or only the failing requests reduces it. The application doesn't write or parse the added text.